Priya administers Claude for a logistics company on Claude Enterprise. A colleague sends her a marketplace ID in chat and asks what that marketplace is called and whether its last sync worked. She wants to look up that single record from a script.

The Claude API has an endpoint for this, Get Plugin Marketplace. It takes one plugin marketplace ID and returns a `PluginMarketplace` object describing that marketplace:

```
GET /v1/organizations/plugin_marketplaces/{marketplace_id}
```

Priya puts the ID into the path in place of `{marketplace_id}` and authenticates with an accepted credential, such as an Admin API key with the `read:plugins` scope. In the documented example, the response includes `name` and `sync_status`, which answer her colleague's two questions. The endpoint belongs to the Plugins API, which only Claude Enterprise organizations can use. Organizations with HIPAA readiness enabled are excluded too.